**Keeping one model constant across all platforms**

Intersecting the model lists of the Claude API, both Amazon Bedrock entries, Claude Platform on AWS, Google Cloud (Google managed) and both Microsoft Foundry hostings leaves six models for background compaction (async compaction, in beta). An application that must summarize asynchronously with an unchanged model on all of them picks from Claude Haiku 5.5, Sonnet 5, Sonnet 5.5, Opus 4.8, Opus 5 and Opus 5.5. If the choice has to be a Haiku model, no version other than Claude Haiku 5.5 appears on any list.